Computer use on Amazon Bedrock changes shape with Claude Opus 5.6. Whether the Messages API code starts from Claude Opus 5.5 or Claude Sonnet 5.5, the toolset takes over from the tool named `computer_20251124`. Teams leaving Claude Sonnet 5.5 also have a thinking setting to clean up, and this step isn't limited to Bedrock: they delete the thinking type called `between_tools`.